Dark text and anchors set in `#4a403a`, with neutral backgrounds in `#d4b896`, mark one of the themes in the theme-factory skill that Anthropic keeps in its anthropics/skills GitHub repository. The dark shade is called Chocolate Brown and the background shade Warm Beige. Both come from the four-color autumnal palette of the Golden Hour theme.